**So I just added Windsor.ai for Finance to Claude and haven't hooked up any of my accounts yet. Is there something in the plugin that handles setup?**

There is: the finance-get-started skill. Its job is to set up Windsor.ai for Finance and get you to a first answer. That includes signing in to the Windsor.ai finance MCP server and connecting Stripe, QuickBooks, PayPal, Xero, Chargebee or Braintree. The skill covers reconnecting those services as well as connecting them, so it applies beyond the very first setup. It is one of five skills in the plugin, alongside finance-insights, finance-manage, quickbooks and stripe.